**Skipping SSH setup for a workshop**

Tomás teaches a weekend coding class and wants twenty students to load the same set of plugins from a public repository. In his trial run, a student machine stopped with `SSH host key is not in your known_hosts file`, and he doesn't want to walk everyone through accepting fingerprints.

His repository serves as a Claude Code plugin marketplace, a catalog that Claude Code installs plugins from. Because it's public, there is a shorter route: add the marketplace by its `https://` URL. Doing so avoids SSH entirely, and the SSH host key errors go with it.

Tomás hands out the command with the repository's `https://` address as the source:

```shell
claude plugin marketplace add <source>
```

This shortcut is for public repositories. A clone that does go over SSH still uses `StrictHostKeyChecking=yes` and refuses a host whose key hasn't been accepted.